**I've run vulnerability programs for years, so my first question about any tool is prioritization. A colleague told me the Rapid7 Bulk Export plugin for Claude can prioritize using EPSS. Is that right, and what else does it claim to handle?**

Your colleague is right. The Claude marketplace listing for Rapid7 Bulk Export names EPSS-based prioritization as one of three supported capabilities. The other two are export reuse and cross-cloud vulnerability tracking. The listing's exact sentence is: "Supports export reuse, EPSS-based prioritization, and cross-cloud vulnerability tracking." These are the listing's own claims about the plugin, which exports Rapid7 InsightVM vulnerability data, loads it into a local DuckDB database and makes it available for SQL queries.